**Q: I turned off `Enable Claude Tag in Slack` to build a channel allowlist on our Enterprise plan. Anything else to reset?**

Yes. Any Slack workspace or channel (each is a "scope" in Claude Tag's settings) that has its own On setting must go back to `Inherit`. You can do that with the `Use inherited setting` link under the scope's enable switch, or through `Claude Tag version` under `Advanced`.

Check the workspace scope in particular. On the Enterprise plan, launching setup for a single workspace turns that workspace's switch on, so it may hold an On value you never set by hand. Once those scopes inherit again, turn on `Enable Claude Tag in this channel` for the approved channels only.